**We want Claude to apply our own pricing rules and read proprietary data through an internal API. Which kind of tool is that, and who runs it?**

That is the case for user-defined client tools in the Claude API, which are the approach for custom business logic, internal APIs and proprietary data. "Client" means your application runs the code. You write the schema, and you are responsible for both execution and the agentic loop. The loop works like this: while `stop_reason` is `"tool_use"`, run each requested tool, format the outputs as `tool_result` blocks, and send them in a new request together with the earlier messages and Claude's response.